Server API key is the name that self-hosted Claude Managed Agents gives to the credential for requests to your own server. Three kinds of client hold it: your applications, meaning your code and scripts that reach the server through the SDK or CLI; the `ant` CLI; and the admin CLI, `cma-server-admin`, which creates environments and their environment keys. Its scope is requests to the server. The server's outgoing model calls use a separate inference credential, and polling workers use an environment key.